Claude in Chrome, in a Claude Academy example of logging sales calls, handles an attendee with no Salesforce match by asking the user. A discovery meeting with NewCo has the attendee email alex@newco.io, and no contact matches it. Claude gives the meeting the status "Needs input" and offers three options: create a new contact record, log the activity against the Account only, or skip this one. The extension is available to all paid plan users.